**Comparison: Three Views of Claude in Legal and Professional Work**

Anthropic's Claude Resources page lists a product feature, a customer story and an executive's assessment among its law entries. They differ in kind, as the table shows.

| | Claude for Legal | ABC Legal | Thomson Reuters |
|---|---|---|---|
| Type of item | Product feature | Customer story | Executive's view |
| What is named | Ready-to-use artifacts | Claude Managed Agents | Claude Fable 5 |
| Who is involved | Legal teams | ABC Legal's employees | Joel Hron, CTO |

The product feature is a set of starting materials. Claude for Legal ships with artifacts for legal work that are ready to use, and teams are able to adapt them with their own data and connectors and to share them across the business.

The customer story reports a change in how one company adopted AI. ABC Legal, according to the Claude Resources page, went from scattered experiments to a governed fleet of specialized agents, and it did so with Claude Managed Agents. The story's title says that the company "turned every employee into a builder."

The third item is an opinion about a specific model. Joel Hron, chief technology officer (CTO) at Thomson Reuters, has spent years putting AI inside products trusted by lawyers and accountants. He considers Claude Fable 5 a critical evolution in what is possible with AI for knowledge work. That judgment is Hron's own, and it appears in an article titled "Working at the frontier: How Thomson Reuters builds AI for high-stakes professional work."